Two engineers at a fitness startup are splitting the work of adding Zoom calls to their React Native app. Lars handles the Android project and Noor handles the iPhone one, and each wants to know what native setup falls to them.

The partner-built Zoom plugin, in the GitHub repository anthropics/knowledge-work-plugins, lists platform prerequisites for `@zoom/meetingsdk-react-native` in its Meeting SDK React Native setup guide. On Android, the project must include the Zoom Meeting SDK dependency in gradle along with the required permissions. On iOS, the Podfile and framework setup must be aligned with what the package expects.

That gives Lars two tasks, the gradle dependency and the permissions, while Noor checks the Podfile and the framework setup. The guide points readers to separate Android Setup and iOS Setup pages for each platform.